**What Claude produces for a discovery memo request**

Claude, asked for a legal memo analyzing discovery documents, produces a comprehensive legal analysis document in .docx format. The document is organized into clear sections and carries citations to the source documents, which makes it easier to locate materials for briefing or settlement discussions. Cited document numbers, dates and quotes must be verified before any of it is used in filings.